**Our company has a second email domain, plus a few people on Gmail and one university collaborator. Can I let all of them find our Claude Console organization when they sign up?**

The second company domain can be allowed, but the other two can't. Organization discovery, the feature that lets people find and join your Console organization at signup, works from a list of allowed email domains. Personal email domains like Gmail and .edu domains can't be added to that list.

For the second domain, an Admin clicks "Add domain" under Domains on the Security page, verifies the domain, and toggles Discoverable on. Discovery is unavailable while single sign-on (SSO) is enabled for the organization.